# Three clocks that start when a customer approves your app

Linked billing is a beta feature of Claude Platform. A customer approves your OAuth app once, and your back end can then bill Claude API requests to that customer's Claude organization. Three time limits shape the code that runs after the approval.

**Five minutes: the authorization code.** The browser returns to your redirect URI carrying a code, which expires after 5 minutes. Trade it for tokens at `auth.claude.com` at once. This code exchange sends the code along with the PKCE code verifier (the random secret that your back end created when the approval began), the redirect URI from your pushed authorization request, and a client assertion. An expired or already-used code gets `invalid_grant`. A wrong redirect URI or verifier gets the same error and also uses up the code, so the customer must approve again. A timeout is handled differently: send the same code once more.

**About ten seconds: the new connection.** After the exchange, the connection can take about 10 seconds to start working. A first billed request refused with `user_profile_billing_not_authorized` inside that window should be sent again after the window passes.

**Up to one hour: the access token.** The `access_token` from the exchange is the customer's own token and is separate from your service account's. It can bill this one customer only, for up to 1 hour. Keep it as a secret.

The exchange also has a limit that is counted in uses, because it hands over the OAuth tokens a single time. Requests billed as your operator service account work without them, but using a separate credential for each customer requires them, so save them regardless. A refresh token, if you asked for one, can't be obtained again unless you unlink the customer and they link again.